A school principal faces several planning jobs in one month: weighing the school's strengths and weaknesses, setting goals for the term, preparing a staff meeting, and helping a new teacher structure a unit. He prefers to see each plan laid out visually.

MindMeister, a mind map tool listed as a plugin in the Claude marketplace, covers these through the MindMeister MCP server, which links a MindMeister workspace to an AI assistant. Once authorized, the assistant can run planning frameworks visually as maps. MindMeister names SWOT, OKRs, lesson plans, meeting agendas and concept maps, and adds "and more", so the list is not exhaustive. The principal can ask for a SWOT map for the strengths-and-weaknesses review, an OKR map for the term's goals, a meeting agenda for the staff session, and a lesson plan or concept map for the new teacher.